# How to watch a file rewind happen with the Claude Agent SDK

File checkpointing in the Claude Agent SDK records changes an agent makes through the Write, Edit and NotebookEdit tools so that files can be put back later. A small interactive demo shows the whole cycle: the agent adds doc comments to a utility file, the script asks whether to rewind, and a yes brings back the original file.

1. Install the Claude Agent SDK. The demo depends on it.
2. Create `utils.py` (or `utils.ts` for TypeScript) containing four simple functions: `add`, `subtract`, `multiply` and `divide`.
3. Next to it, create `try_checkpointing.py` (or `try_checkpointing.ts`). The Python version starts from these options:

```python
options = ClaudeAgentOptions(
    enable_file_checkpointing=True,
    permission_mode="acceptEdits",
    extra_args={"replay-user-messages": None},
)
```

   The first option tracks file changes so they can be rewound. The second accepts the agent's file edits automatically, so no prompt interrupts the run. TypeScript spells that setting `permissionMode: "acceptEdits"`.

4. Open the utility file in your editor before starting. You will see comments appear in real time, and you will see them vanish if you rewind.
5. From the directory that holds the utility file, start the script:

```bash
python try_checkpointing.py
```

or, for TypeScript:

```bash
npx tsx try_checkpointing.ts
```

The script sends a prompt such as "Add doc comments to utils.py" and then asks `Rewind to remove the doc comments? (y/n):`. Entering `y` restores the file, while any other answer keeps the modified version. A rewind affects files on disk only, and the conversation history stays intact.